Up to approximately 97% lower cost and approximately 60% lower latency are the reductions Anthropic cites for long prompts that supply Claude with background knowledge and examples. The cost figure is an upper bound, and both numbers are approximate. They describe prompt caching, a feature of the Claude Platform.